To make Asana's V2 MCP server at `https://mcp.asana.com/v2/mcp` available in Claude Code under the name `asana`, the user opens their own terminal and supplies the HTTP transport, their OAuth app's Client ID, the bare secret flag and callback port 8080. Step 2 of the Asana plugin's `/asana-setup` instructions combines these into a single `claude mcp add` call, where `YOUR_CLIENT_ID` is replaced with the real ID:

```bash
claude mcp add --transport http \
  --client-id YOUR_CLIENT_ID --client-secret \
  --callback-port 8080 \
  asana https://mcp.asana.com/v2/mcp
```